`filter[]` is the query parameter that scopes results on the Claude API's beta Get Skill Usage endpoint, `GET /v1/organizations/analytics/skills` (Claude Enterprise, `read:analytics` scope). Each entry has the form `dimension:value`, as in `filter[]=rbac_group_id:{id}`. The parameter can be repeated up to 100 entries. Entries on the same dimension combine as OR, and entries on different dimensions combine as AND. The request below matches `chat` or `cowork` usage whose share status is also `organization`:

```http
GET /v1/organizations/analytics/skills?filter[]=product:chat&filter[]=product:cowork&filter[]=share_status:organization
```